The single-agent deployment model is an architecture pattern in Anthropic's financial services guide to building autonomous AI agents. It focuses on one specific use case. The guide calls the pattern "Perfect for your first production agent" and tells financial institutions implementing Claude in Bedrock to begin with it. Its stated advice is "Start here to prove value before scaling."